The `read-only` block type of Claude Code's self-hosted Agent Proxy doesn't make BigQuery read-only. With `read-only` or even `all` in `SELF_HOSTED_AGENT_PROXY_BLOCK_DANGEROUS_CLOUD_CALLS`, queries and jobs can still write or export data, and a job can write to any dataset or bucket that grants the proxy's Google Cloud identity write access. Grant the identity no BigQuery roles beyond BigQuery Data Viewer and BigQuery Job User. Those roles still allow exports, so use VPC Service Controls to limit where data can go.